**Making one input mandatory and limiting another to two choices**

A `get_weather` tool for the Claude API can't work without a place, but the temperature scale may be omitted and, if given, must be `celsius` or `fahrenheit`. JSON Schema expresses both rules: listing only `location` under `required` leaves `unit` optional, and an `enum` fixes the permitted values. The object holding these rules is the tool definition's `input_schema`.

```json
"input_schema": {
  "type": "object",
  "properties": {
    "location": {
      "type": "string",
      "description": "The city and state, e.g. San Francisco, CA"
    },
    "unit": {
      "type": "string",
      "enum": ["celsius", "fahrenheit"],
      "description": "The unit of temperature, either 'celsius' or 'fahrenheit'"
    }
  },
  "required": ["location"]
}
```